**Troubleshooting: the `claude-api` skill did not activate**

*Symptom:* Claude is helping with code but does not appear to be drawing on the `claude-api` skill, the Agent Skill that carries current reference material for the Messages API and Claude Managed Agents (beta).

*Check 1: Is the skill present?* Claude Code ships with it bundled. In another environment that supports Agent Skills, install it from the open-source Anthropic skills repository (github.com/anthropics/skills):

```bash
npx skills add https://github.com/anthropics/skills --skill claude-api
```

*Check 2: Has an automatic trigger occurred?* Three kinds of situation activate the skill without a command:

- The code imports an Anthropic SDK. The package is `anthropic` in Python and `@anthropic-ai/sdk` in TypeScript/JavaScript.
- You asked Claude to build, debug or optimize something that uses the Claude API, an Anthropic SDK or Managed Agents.
- You added, modified or tuned a model reference or a Claude feature in a file. Those features include prompt caching, adaptive thinking, compaction, tool use, batch, files, citations and memory.

*Check 3: Is the work outside the skill's scope?* Staying inactive is the expected behavior for general programming tasks, for ML and data-science work, and for code that imports another AI SDK such as OpenAI's. Reformatting an unrelated utility function, for instance, is general programming and does not trigger it.

*Fix:* Invoke the skill by hand. Typing the command works in any environment where the skill is installed:

```text
/claude-api
```

A subcommand or ordinary prose may follow the command. If the goal is to move an application to a newer Claude model, the `migrate` subcommand returns step-by-step guidance that covers breaking changes and behavior shifts:

```text
/claude-api migrate
```